**Seen enough output. Cancel how?**

*Rust, Anthropic SDK. I read streamed text until a marker appears and want to quit there. In other languages I passed some cancellation object around.*

Drop the stream. Dropping is how the Anthropic Rust SDK (beta) cancels a stream, and the same rule covers any other request that hasn't finished, streamed or not.

For your marker case, leave the loop and drop the value:

```rust
let mut stream = client.messages().create_stream(params).accumulate().await?;
while let Some(event) = stream.try_next().await? {
    if let Some(text) = event.text_delta() {
        if text.contains("END") {
            break;
        }
        print!("{text}");
    }
}
drop(stream);
```

The `drop(stream)` line is the cancellation step.